# Decision guide: which Go SDK helper for self-hosted managed-agents sessions?

With self-hosted managed-agents sessions, your own process executes the tools. The Anthropic Go SDK uses the same `anthropic.BetaTool` shape here as in its Messages tool runner, so the choice is about how much of the lifecycle you want to own.

**You want everything handled.** Create a worker with `environments.NewEnvironmentWorker(client, environments.EnvironmentWorkerOptions{...})` from `github.com/anthropics/anthropic-sdk-go/v2/lib/environments` and call `worker.Run(ctx)`. It polls the environment for work. For every session it prepares the workdir and skills, runs your tools, and keeps the work item alive until the session finishes.

**You have already claimed an item.** `worker.HandleItem(ctx, environments.HandleItemOptions{...})` performs the same job for that single item.

**You want your own polling loop.** Iterate `environments.WorkPoller` with `AutoStop` turned off, and pass each item on:

```go
worker.HandleItem(ctx, environments.HandleItemOptions{
	WorkID:         work.ID,
	EnvironmentID:  work.EnvironmentID,
	SessionID:      work.Data.ID,
	EnvironmentKey: environmentKey,
	WorkSecret:     work.Secret,
})
```

If an earlier process already sent heartbeats for the item, also set `ExpectedLastHeartbeat` to the last `last_heartbeat` that process received.

**You want to observe each call.** Use `client.Beta.Sessions.Events.NewToolRunner(ctx, sessionID, anthropic.SessionToolRunnerOptions{...})` directly, followed by `defer runner.Close()`. For each call the session is waiting on, it runs the matching tool, posts the result and yields the dispatched call. It does not send heartbeats for the work item. The worker is what sends them.

**You need the standard tools.** Whichever helper you pick, `agenttoolset.BetaAgentToolset20260401(env)` from `github.com/anthropics/anthropic-sdk-go/v2/tools/agenttoolset` returns `bash`, `read`, `write`, `edit`, `glob` and `grep`, the `agent_toolset_20260401` set, as an ordinary `[]anthropic.BetaTool` that you can filter or extend. The file tools stay inside the workdir, account for symlinks and are safe without a sandbox. `bash` has no restrictions, so run it inside a sandbox.